# Timeline: Claude Code Opens Up to Other Software (1.0.18 to 1.0.52)

Between versions 1.0.18 and 1.0.52, Claude Code added SDKs, hooks, and steadily wider support for MCP servers, which supply tools and resources to Claude Code and can be inspected with the `/mcp` command.

- **1.0.18:** The `/mcp` command began showing a detailed display of server tools, and MCP SSE connections started reconnecting automatically after a disconnect.
- **1.0.22:** The SDK field `total_cost` was renamed `total_cost_usd`.
- **1.0.23:** Two SDKs were released. TypeScript developers imported `@anthropic-ai/claude-code`, and Python developers ran `pip install claude-code-sdk`.
- **1.0.27:** Streamable HTTP MCP servers became supported, remote MCP servers (SSE and HTTP) gained OAuth support, and MCP resources could be @-mentioned.
- **1.0.35:** Support arrived for MCP OAuth Authorization Server discovery.
- **1.0.38:** Hooks were released, with thanks to community input in issue #712 of anthropics/claude-code on GitHub. Their documentation is at https://code.claude.com/docs/en/hooks.
- **1.0.44:** Tool results of type `resource_link` became supported, and the `/mcp` view started displaying tool annotations and tool titles.
- **1.0.48:** MCP server configuration gained support for expanding variables.
- **1.0.52:** Claude Code added support for MCP server instructions.

OAuth for MCP came in two steps, with remote servers supporting it in 1.0.27 and Authorization Server discovery following in 1.0.35. The `/mcp` display was likewise built up in stages, from the tool listing of 1.0.18 to the annotations and titles of 1.0.44.